Opening a household's estate brief, a client service associate finds several table cells reading "— pending estate documents" where she expected names. She asks why the obvious answer wasn't filled in. The estate-and-tax-brief skill in Anthropic's Claude for Financial Advisors plugin forbids guessing. It tells Claude never to fabricate any of these:

- what an estate plan says
- whether a document is signed
- an account's actual titling or beneficiary
- what a prior year's return reported
- what happened in a prior meeting

Missing data is marked "— pending [connector/documents]" instead. In the comparison table, an unknown cell is never blank and never guessed. A titling value no system returned reads "— pending [system]", and the **Match?** column on a row with either side pending reads "can't compare — [the side that's missing]", never "Yes" or "No".